**Q: My notes say Claude Code releases are downloaded from `storage.googleapis.com`. Why do I see a different host during installation?**

Your notes predate Claude Code 2.1.116 (April 20, 2026). In that release, both Claude Code itself and its installer switched to a new release location:

```text
https://downloads.claude.ai/claude-code-releases
```

The address it replaced was:

```text
https://storage.googleapis.com/claude-code-dist-86c565f3-f756-42ad-8dfa-d59b1c096819/claude-code-releases
```

The host changed from `storage.googleapis.com` to `downloads.claude.ai`, while the final path segment, `claude-code-releases`, stayed the same. Scripts or notes that name the old Google Cloud Storage address describe the behavior before version 2.1.116.